**Q: I'm a PM with no design or engineering help this quarter. Has a product manager really built a prototype alone in Figma Make, and how long did it take?**

Holly Li, the product manager for Figma Make itself, said she did it in five minutes. In Anthropic's case study of Figma she recounted, "I prototyped a new product flow with Figma Make in five minutes." She contrasted that with her earlier situation: "Before, that would have been literally impossible for me to do alone as a product manager without design and engineering support." Figma Make is Figma's Claude-powered product for building prototypes or apps from a prompt or an existing design. The five-minute figure describes Li's own experience with one product flow.